A remote Model Context Protocol (MCP) server that you have not signed in to can appear flagged in Claude Code's `/mcp` list, which tells you to go through its OAuth flow. Other cases, such as a server rejecting a configured `Authorization` header, are displayed differently. The flag comes from the server's response, and two status codes trigger it equally: `401 Unauthorized` and `403 Forbidden`.